**Self-test: which Amazon Bedrock requests get attributed?**

A user profile ID attributes a Claude request to an end customer. For each case, decide whether the request is set up correctly, assuming the AWS account is already linked to the organization that created the profile.

**1. A streaming Messages API call on Claude on Amazon Bedrock (`bedrock-runtime`), with the ID in the body.**
Correct. On `bedrock-runtime`, user profiles work with the Messages API, `InvokeModel` and `Converse`, and streaming is covered. They also work on the other offering, Claude in Amazon Bedrock (`bedrock-mantle`).

**2. A `Converse` call with `user_profile_id` at the top level of the body.**
Wrong place. `Converse` takes the field inside the body's `additionalModelRequestFields` object.

**3. An `InvokeModel` call with `user_profile_id` at the top level of the body.**
Correct. The top level is the location `InvokeModel` uses.

**4. A request to Claude Opus 4.1 that includes the ID.**
Remove the ID. Every model accepts one except Claude Opus 4.1, and carrying it there can cause a `400`. Once the ID is gone, the request isn't attributed to an end customer.

**5. A batch inference job that includes the ID.**
Remove it here too. Batch inference jobs should be submitted without a user profile ID.

**6. A call through an earlier version of `AnthropicBedrock`, the SDK client for `bedrock-runtime`, with no extra handling.**
Unattributed. Earlier versions attribute a request only if you add the ID yourself. The latest version takes the ID directly, but check which models need an earlier SDK version before you upgrade.